**Q: Which Compliance API endpoint lists Cowork sessions started on web or mobile?**

Use this one:

```
GET /v1/compliance/apps/sessions/remote
```

It lists Cowork sessions that were started on claude.ai web or mobile. Anthropic announced it on August 3, 2026, as part of a beta for Claude Enterprise organizations, so it applies to that account type. Listing is the endpoint's job; to read a session's transcript, call the separate endpoint `GET /v1/compliance/apps/sessions/remote/{session_id}/messages`. Your existing Compliance Access Key works for this, with the `read:compliance_user_data` scope.